**Q: Under Anthropic's suggested prompt, when is a Claude executor allowed to depart from what the advisor told it?**

The advice-handling block for the advisor tool (beta) starts by telling the executor, the model doing the work, to give the stronger advisor model's advice serious weight. It then names two grounds for adapting:

1. The executor followed a step and it failed empirically.
2. Primary-source evidence contradicts a specific claim, as in "the file says X, the paper states Y."

A passing self-test does not qualify. The block reads it as a sign that the test doesn't check what the advice is checking, and says it is no evidence that the advice is wrong. If the advisor flags an edge case and the executor's own test stays green, the executor should suspect the test's coverage.